Preparing a team to move from single-player AI to multiplayer AI, and understanding what the team gains from the move, is the subject of a 45-minute beta course in Claude Academy. Its content comes in 5 lessons plus 1 quiz, and it is listed as "Building effective human-agent teams (beta)".